The ElevenLabs plugin for Claude, which manages ElevenAgents voice and chat agents from the chat, lists six knowledge base tools on its Claude marketplace page:

```
agents_create_kb_folder
agents_create_kb_text
agents_create_kb_url
agents_delete_kb_document
agents_bulk_move_knowledge_base
agents_bulk_delete_knowledge_base
```

Four of the names shorten "knowledge base" to `kb`, while the two bulk tools spell it out. Three are create tools, two are delete tools and one is a move tool.